**Q: I'd like to group Access Transparency events by conversation using `resource_details.parent`, but it's never populated. What am I missing?**

Nothing is wrong on your side. On an `anthropic_access` activity, which records an Anthropic employee's view of your covered content, `resource_details.parent` is meant to identify the content's parent, such as the conversation ID containing a message. It is currently `null` or omitted until resources with parents are supported.

The other two fields identify what was accessed:

```json
{ "resource_details": { "type": "message", "id": "msg_1234ABCD" } }
```

`type` is an enum whose only current value is `message`, and it is extensible for future resource types. `id` identifies the content and is a string or null. Your parser should accept a null `id` and a null or missing `parent`.